Claude Fable 5.2 and Claude Mythos 5.2 both apply the history-editing check, which concerns changes to earlier conversation turns, to every account. Relative to Claude Fable 5.1, where edited history might or might not get a 400, this is a breaking change. A second limit applies to Claude Fable 5.2's thinking blocks: they work only in the account that produced them or in one linked to it.